**Questions and answers about `ant`, the Anthropic CLI**

*What is `ant`, and how much of the API does it reach?*
It is Anthropic's command-line tool for Claude Platform. Every API resource is available in it as a subcommand, so its coverage is not limited to a handful of common operations.

*Our agent definitions should be reviewed like code. Does the CLI help?*
Yes. The `ant apply` command is the recommended route for holding resources as files under version control. Six kinds are covered: agents, environments, skills, memory stores, vaults and deployments.

*Which flags should I expect on `ant apply`?*
Its flags include these six:

```
--dry-run
--yes
--force
--prune
--upgrade
--lock-file
```

A flag is appended to the command in the usual way, as in `ant apply --dry-run`.

*Can I look at a Managed Agents session without writing a client?*
Use `ant beta:sessions connect`. A session is one of the Managed Agents resources, and this command opens an interactive viewer for it. The viewer has keybindings, and it shows a prompt at which you allow or deny tool calls.

*Is the terminal the only view?*
No. The `--web` flag of `ant beta:sessions connect` gives you a local viewer instead. That viewer follows its own rules for its URL and its lifetime, so check those rules before you depend on a viewer URL.

*Are `ant apply` and `ant beta:sessions connect` alternatives to each other?*
They do different jobs. The first works with resource definitions kept in files, and the second lets you view and interact with a session.